# Post-incident note: a Ruby worker, an `http` address and a missing key

**Context.** A team moved its Ruby worker to the Anthropic Ruby SDK release for Claude API version `2026-10-21`. The worker reaches the Claude API through an internal gateway that looks for the key in `X-Api-Key`.

**What changed underneath.** The Anthropic SDKs and the `ant` CLI used to send `X-Api-Key: <key>`. For this API version they send `Authorization: Bearer <key>`. In Ruby, `api_key:` and `ANTHROPIC_API_KEY` on `Anthropic::Client` now fill the same header that `auth_token:` already uses. The Claude API takes a key in either header, so the gateway was the component that no longer found it.

**First fix.** The team added a middleware, a lambda that receives each request and the next handler, to put the key back:

```ruby
send_x_api_key = lambda do |req, nxt|
  next nxt.call(req) unless req.headers["authorization"] == "Bearer #{api_key}"
  nxt.call(req.with(headers: {**req.headers.except("authorization"), "x-api-key" => api_key}))
end

client = Anthropic::Client.new(api_key: api_key, middleware: send_x_api_key)
```

**Second surprise.** One environment still addressed the gateway over `http`, and the gateway redirected to `https` on the same host. The Ruby SDK treats that as a redirect to another origin and drops `Authorization` when following it. Since the key now lives in that header, the redirected request carried no key.

**Why the guard stayed.** An engineer proposed deleting the lambda's first line so that `x-api-key` would be attached every time. The team rejected this: the guard exists to leave alone any request that doesn't carry the key, and a request redirected to another origin is exactly such a request. The team pointed the worker at the `https` address instead.

**Follow-up.** `Anthropic::AWSClient` takes no `middleware:` argument, so code using it passes `request_options: {middleware: send_x_api_key}` with each request.